**Compliance and data-handling features on Claude Models on Google Cloud (Anthropic managed)**

Zero data retention (ZDR) is available on request on Claude Models on Google Cloud (Anthropic managed), the Anthropic-run Claude API reached through a Google Cloud project. It sits alongside five related features. The Compliance API setting is in the Claude Console, and the Activity Feed is accessed through the API. The Safety Cases API is in beta. Customer-managed encryption keys (CMEK) work with Google Cloud KMS keys. HIPAA readiness is also offered, subject to its own requirements.